**Is `attributionProject` in Claude Code an admin-only setting, and what if I never set it?**

*I thought anything touching usage reports had to be in managed settings.*

Not this key. `attributionProject`, which groups Claude Code usage under a claude.ai Project, is valid in all four kinds of settings file: user (`~/.claude/settings.json`), project (`.claude/settings.json`), local (`.claude/settings.local.json`) and managed. Its value is a string holding a Project UUID, a Project ID, or a billing group on a Claude apps gateway.

By default it's unset. Your usage then lands under a Project only when something else names one, for example your organization's default from `attributionProjectPolicy`. The key needs Claude Code v2.1.305 or later, reporting by Project needs an eligible Claude Enterprise organization, and a repository's own files count only in a trusted folder.